Where does the one-time code that reaches a product's back end come from? It is issued after an Admin or Billing role holder in the customer's Claude organization signs in at `auth.claude.com` and approves the developer's app, and the browser carries it back. The person arrived at that page because the back end redirected their browser there. What triggered the redirect was the "Link your Claude organization" button, the entry point of Linked billing, the Claude Platform OAuth beta feature for customer-paid usage.